Months after submission, a journal referee asks a graduate student exactly how Figure 3 was made and which software versions were involved. Had he made the figure in Claude Science, the answer would be attached to it.

Claude Science treats figures, tables, reports and notebooks as first-class objects rather than files to dig up afterward. Each one ships with its provenance, a record of where it came from, in four layers:

- a human-readable description of what was done;
- the exact reproducible code that produced it;
- the conversation itself and the reasoning that led there;
- a snapshot of every package and version used.

For the referee, the description and code show the method, the package snapshot answers the version question, and the conversation shows why the choices were made.